Priya manages a platform team whose developers reach Claude Code through three different cloud providers. She wants an upper limit on how much effort sessions can be set to use, one that holds on every provider, while leaving people free to turn it down for simple jobs.

Claude Code 2.1.267 added a setting for this, `maxEffortLevel`. It caps the effort level on every provider, including Bedrock, Vertex and Foundry, so all three groups on her team fall under it. Priya can write the setting in two places: at the top level of the settings, or per model under `modelSettings` when she wants a cap for one particular model. The setting is only a ceiling. Users can still pick a lower level than the one that `maxEffortLevel` names.